# Questions and answers: the authorization server in the MCP flow

These answers describe Model Context Protocol (MCP) authorization, version 2026-07-28, for HTTP-based transports. The authorization server interacts with the user if necessary and issues access tokens for use at the MCP server.

**How does the client learn the server's endpoints?**
Once it has chosen an authorization server, the client sends a GET request for that server's metadata. It tries the OAuth 2.0 and OpenID Connect discovery endpoints in priority order, and this happens ahead of client registration.

**What happens when `client_id` is a URL?**
That is the Client ID Metadata Documents mechanism, where the client identifies itself by an HTTPS URL. The authorization server detects the URL format, retrieves the JSON metadata document found there, and validates the metadata along with its `redirect_uris`.

**What arrives at the callback?**
After the user authorizes, the browser is redirected to the client's callback with an authorization code and `iss`, the issuer identifier from RFC 9207. The client validates `iss` against the issuer it recorded earlier, and does so before sending the token request. Servers SHOULD include `iss`. If the metadata sets `authorization_response_iss_parameter_supported` to `true` and `iss` is absent, the client rejects the response.

**What does the token exchange contain?**
The token request carries `code_verifier`, the PKCE counterpart of the `code_challenge` sent earlier, and `resource`. The response holds an access token and may include a refresh token. The client presents the access token on its MCP requests, and traffic continues for as long as the token is valid.